**Why a variable may be missing inside a hook**

A process started for a Claude Code hook (a handler triggered by a lifecycle event) begins from the parent environment, yet some variables set in the parent are not visible to it. Claude Code strips them out. The stripped variables include the exporter settings matching `OTEL_*` and the token in `CLAUDE_CODE_OAUTH_TOKEN`, though the list is not limited to those. For hooks belonging to some official Anthropic plugins, that token can be available under a different name, `ANTHROPIC_AUTH_TOKEN`.